**Zoom Virtual Agent bot needs to pass a customer to a human. What do I listen for, and what happens next?**

Listen for the `support_handoff` payload. That is the first step of the bot-to-agent escalation scenario in the virtual-agent skill of the Zoom plugin, the partner-built Claude plugin in Anthropic's knowledge-work-plugins repository on GitHub.

The skill recommends two more steps after the payload arrives. Persist it to your backend, where it serves CRM or ticket enrichment, meaning that the payload's contents are added to the customer record or the support ticket. Then route the customer into the live support workflow. In order, the sequence is to catch `support_handoff`, store it, and move the customer on to live support.